**Mouse capture in Claude Code fullscreen rendering**

Mouse capture means Claude Code receives mouse events itself while in fullscreen rendering, a research-preview mode of the CLI. It is the most common friction point in that mode, especially over SSH or inside tmux. While Claude Code captures the mouse, your terminal's native copy-on-select stops working. A click-and-drag selection exists inside Claude Code rather than in the terminal's selection buffer, so tmux copy mode, Kitty hints, and similar tools don't see it.